A drone-mapping firm's administrator agrees to unblock Claude's web console for the developers of a flight-report summarizer. She plans to permit just the one item with "claude" in its name and skip the rest.

One item is too few. For Claude Models on Google Cloud (Anthropic managed), the Claude Console app is allowed in the Google Admin console, where the **Access to Google data** choice **Specific Google data** lets the app request only the scopes the administrator specifies. All three of these must be specified:

- `openid`
- `email`, which is also written `https://www.googleapis.com/auth/userinfo.email`
- `https://www.googleapis.com/auth/claude.api`

The two spellings of the email scope name the same scope. The Claude Console requests these three and no others. After specifying them, the administrator, who needs the **Service Settings** privilege, clicks **Continue**, reviews the settings, and clicks **Finish**.